**Where does the JSON schema come from when a Python function becomes a Claude tool? I don't see one anywhere in my colleague's code.**

It is generated from the function itself. In the Anthropic Python SDK, tools for the beta tool runner are ordinary functions with type hints and a docstring, decorated with `@beta_tool`. The decorator inspects the function arguments and the docstring and derives the tool's JSON schema from them.

```python
from anthropic import Anthropic, beta_tool


@beta_tool
def calculate_sum(a: int, b: int) -> str:
    """Add two numbers together.

    Args:
        a: First number
        b: Second number
    """
    return str(a + b)
```

The type hints and docstring are inputs to the schema, so they should stay in place. With the async client, use `@beta_async_tool` and `async def` instead.